Priya inherited a wiki page from a former teammate. It says the nightly dependency check "lives under routines," but her Claude Code screens use a different term, and she wonders whether the automation was retired.

The feature was renamed. Routines are now cloud scheduled tasks in Claude Code: a saved prompt, repositories and connectors that run automatically in the cloud. The feature is in research preview.

The earlier name survives in several places Priya may meet:

* The web address is still `claude.ai/code/routines`, where she can manage the nightly check.
* In the CLI, `/routines` is an alias for `/schedule`.
* Some versions of the Desktop app used with a third-party provider still show a **Routines** sidebar entry, a **New routine** button and other labels with the old name.

All of these refer to scheduled tasks.